A training coordinator named Marguerite Osei is writing onboarding notes for two groups of administrators at her agency. One group consists of tenant administrators, who work at the tenant level above individual organizations. The other group consists of organization owners, who set behavior for a single organization. She had started two separate documents, expecting two different screens with different options.

Most of that duplication is unnecessary. In the Claude for Government admin portal, the Config page works the same way at the tenant level and at the organization level, and both levels show the same list of settings. Marguerite can describe the settings once.

Her notes still need one caveat for organization owners, who reach the page through **Settings > Config** in the organization view: a setting marked **Locked by your tenant** can be changed only by a tenant administrator.